Adoption, efficiency, quality and satisfaction are the four dimensions that success metrics for an AI pilot typically cover. Timing and agreement both matter in Anthropic's advice: the measures are established ahead of the pilot's launch, in concrete terms that stakeholders have understood and accepted. This recommendation on aligning around success metrics appears in Anthropic's Enterprise AI Transformation Guide.